**Q: Which Craft plugin tools let Claude work with collections, including their schemas and items?**

Eight of the tools on the Craft plugin's Claude Marketplace listing relate to collections, and they use three prefixes. For collections themselves there is one tool, `collections_list`. Three tools deal with collection schemas: `collectionSchema_create`, `collectionSchema_get` and `collectionSchema_update`. Four more handle collection items: `collectionItems_get`, `collectionItems_add`, `collectionItems_update` and `collectionItems_delete`. The spelling differs between prefixes, since `collectionSchema` is singular while `collectionItems` and `collections` are plural. Among these eight, the only tool with delete in its name is `collectionItems_delete`.